Amazon Bedrock users should not expect standard Claude Managed Agents session samples to run as written, since most need changes and some parts don't apply on that platform. Bedrock is one of four places where sessions are available in beta, the others being Claude Models on Google Cloud (Anthropic managed), Claude Platform on AWS and the Claude API. Python SDK code reaches sessions through `client.beta.sessions`, and the feature's beta header is `managed-agents-2026-04-01`.